**Letting an operator see the plan before Claude Sonnet 5.5 touches a tool**

In human-in-the-loop work, the person overseeing the agent may want one line of intent ahead of the first tool call and a brief recap when the work ends. Getting both from Claude Sonnet 5.5 takes two edits. Start by deleting any instruction that suppresses updates; "hold all findings for the final response" is an example. Then name the moments when an update is wanted. The model follows such requests for updates at set points when they appear in the system prompt.